**New to Helm here. I need to change a setting on our running Claude Enterprise MCP tunnel. What do I edit and what do I run?**

Make your edits in `values.yaml`, then run a Helm upgrade with the chart version and chart digest that you recorded:

```bash
helm upgrade mcp-tunnel \
  oci://us-docker.pkg.dev/anthropic-public-registry/charts/tunnel:<chart-version>@<chart-digest> \
  -n mcp-tunnel \
  -f values.yaml
```

Replace `<chart-version>` and `<chart-digest>` with your recorded values. The `-f values.yaml` flag should point at your complete values file. The command uses the default name `mcp-tunnel`, so if your install has another install name, put that name in its place. For a new release rather than a settings edit, begin with the upgrade procedure, which verifies and prepares the release first.